SEP-2148, the MCP Contributor Ladder created on 2026-01-15, divides decision-making in the Model Context Protocol project into three levels. Maintainers, Working Group (WG) Leads and Interest Group (IG) Facilitators take day-to-day decisions within their scope. Core Maintainers step in on escalation, on cross-cutting issues, or when their involvement is required, as it is for spec changes and Maintainer approval. The Lead Maintainer intervenes only on contested governance decisions or when the Core Maintainers cannot reach consensus.